**Which request fields can invalidate earlier reasoning?**

A change to any earlier message, to the collection of tool definitions in `tools`, or to the top-level `system` prompt can cost a conversation its reasoning on Sonnet 5.5+, Claude Haiku 5.5 and the other models with the same check. Those three items make up the conversation record held in a `thinking` block's `signature`. Working from whatever the client submitted, the Claude API rebuilds that record and accepts only a match. This comparison is the preserved-thinking check.